When a name could point to more than one item, such as two folders or tags, the response is a candidate list. That behavior comes from server-side name resolution, which lets a project, saved search, folder, tag, coding form or production template be passed to a tool by its name. The tools that work this way are those in the Epiq Discover listing in the Claude marketplace, built for the Epiq Discover eDiscovery platform.